An agent that can pick up tomorrow with today's files and conversation intact depends on stored state. Persistent filesystems and conversation history provide that continuity from one interaction to the next, and the transcript stays in place until it is deleted. A consequence is that the product falls outside Zero Data Retention (ZDR) eligibility, apart from self-hosted Managed Agents under Legacy ZDR. These properties belong to the stateful sessions of Claude Managed Agents, which is in beta.